Some applications built on Claude Platform want users to see only the answer and none of Claude's reasoning text. That need doesn't require switching thinking off, which would stop Claude from reasoning before it answers and would hurt multi-step tasks. Keeping the reasoning while hiding its text is handled in the thinking configuration, where the `display` field is given the value `"omitted"`.